Completed, buffered events arrive on a Claude Managed Agents stream, yet no `event_start` or `event_delta` ever shows up. Two explanations fit this symptom. One is that the work happened on a thread other than the one being read; `GET /v1/sessions/{sid}/threads` lists the session's threads so the developer can find the one that ran. The other is a missing opt-in to live previews on this particular connection. Opting in elsewhere in the session does not carry over, because `event_deltas[]` applies per connection.